**Questions Ruby developers ask about Claude Managed Agents events**

These answers apply to the Ruby SDK's beta sessions API, where `client.beta.sessions.events.stream_events(session.id)` returns a stream that is read with `stream.each do |event| ... end`.

*Is `event.type` a String?*
No, it is a Symbol. Write `:"agent.message"`; a comparison with `"agent.message"` does not match. The usual structure is `case event.type` with `in :"agent.message"` patterns and an `else` branch that ignores the remaining types.

*Does an idle session mean the loop is done?*
It depends on the stop reason. A `:"session.status_idle"` event whose `stop_reason.type` is `:requires_action` means the session is waiting on your code. Keep streaming in that case, and answer every paused call at the event for that call. Any other stop reason ends the loop:

```ruby
in :"session.status_idle"
  break unless event.stop_reason.type == :requires_action
```

*Should an error event stop the loop?*
It should not. Work can remain open after `:"session.error"`, so log `event.error&.message || "unknown"` and continue reading. The event that calls for an unconditional `break` is `:"session.status_terminated"`.

*How does output from a tool my own code runs reach the agent?*
Such a tool is a custom tool. The agent requests it with an `agent.custom_tool_use` event, and the reply refers to that event's `id`:

```ruby
client.beta.sessions.events.send_(
  session.id,
  events: [{
    type: "user.custom_tool_result",
    custom_tool_use_id: "sevt_abc123",
    content: [{type: "text", text: "All 42 tests passed."}]
  }]
)
```

*Can the custom tool run as soon as the request arrives?*
Read the event's `evaluated_permission` first. An `ask` must be confirmed before the tool runs. A `deny` gets neither an execution nor an answer.